**Q: I assumed hands-off Claude Code always meant running inside Docker or a VM. Is that true?**

Not for auto mode. In auto mode, a classifier model reviews actions in your place, and you can start it without any isolation:

```bash
claude --permission-mode auto
```

A sandbox or container is optional here and adds defense in depth. The requirement you're remembering applies to `--dangerously-skip-permissions`, which needs a container, a VM, or the sandbox runtime.

Auto mode has conditions of its own. It requires a supported model, and your organization can turn it off. If it isn't available to your session, Claude Code starts in Manual mode instead. With Claude Code v2.1.283 or later, auto is also the built-in starting mode for interactive terminal and VS Code sessions.